**The `resources` array and memory stores in Claude Managed Agents**

The `resources` array (`Resources` in C# and Go) on a session creation request is where memory stores are attached in Claude Managed Agents. A memory store, a beta feature, is a workspace-scoped collection of text documents that carries information across sessions. Creation is the only moment when attachment can happen. A session that is already running can't have a store added or removed, which sets memory stores apart from file resources. Decide which stores the agent needs before you create the session.